A developer building a release-notes generator wants an agent that can search a codebase, run scripts and write files, and has started hand-writing a function for each of those abilities. Claude Managed Agents, the hosted service in which Anthropic runs the agent loop and a sandboxed container per session, already supplies them. Its prebuilt toolset has the type `agent_toolset_20260401` and contains eight tools: `bash`, `read`, `write`, `edit`, `glob`, `grep`, `web_fetch` and `web_search`.

The developer adds the toolset to the agent config, the reusable and versioned definition of the agent. Release notes come from local files, so the six non-web tools cover the job and the two web tools can be switched off:

```yaml
type: agent_toolset_20260401
configs:
  - {name: web_fetch, enabled: false}
  - {name: web_search, enabled: false}
```